Pointing a codebase at a newer Claude model takes more than replacing a string. An Amazon Bedrock ID has to keep its `anthropic.` prefix, edits for features that partner-operated platforms lack should be left out, and a typed constant like `Model.CLAUDE_OPUS_4_8` has to become `Model.CLAUDE_OPUS_5_5`. A file that mentions a model may be a model definer, a caller, or an opaque string reference, which is determined before any editing. The `claude-api` Agent Skill handles these cases in every language it supports through `/claude-api migrate`.